Claude keeps telling the customer support team that their weekly sync is on Tuesdays, though it moved to Thursdays a month ago. An agent named Wei has been correcting it by hand in each thread.

The likely cause is an outdated note. Claude Tag, Claude's Slack teammate on Team and Enterprise plans, records memories as it works, and there are two ways to fix one. Wei needs no admin role for the first: anyone in the channel can curate memory by asking Claude Tag what it remembers, and then correcting it.

The second route is for an Owner of the Claude organization. From the ⋯ menu on a workspace's or channel's page, the Owner opens **View memory files** and can read, edit, or delete the store. Deleting a memory file there doesn't delete transcripts, which are separate records.